**The `user.custom_tool_result` event on Amazon Bedrock**

`user.custom_tool_result` is an event the client sends to a Managed Agents session on Amazon Bedrock (beta) to provide the result of a custom tool execution. `custom_tool_use_id` holds the id of the `agent.custom_tool_use` event that the result corresponds to. Two fields are optional: `content`, an array of text, image, document or search result blocks returned by the tool, and `is_error`, a boolean stating whether the execution resulted in an error.